**Q: Our router can drop a chat from Claude Fable 5.2 back to Claude Fable 5 mid-session. Do I need to clean the thinking blocks out first, and does the older model see the reasoning?**

No cleanup is needed, and the older model doesn't see that reasoning. Claude Fable 5 can't read `thinking` blocks that Claude Fable 5.2 produced. When a router or fallback makes that switch, the API drops those blocks, the request succeeds, and you aren't billed for the dropped input tokens. Plan for Claude Fable 5 to answer without Claude Fable 5.2's blocks.

Your client's job is the same on every turn: send each `thinking` block back exactly as you received it. On Claude Fable 5.2 that includes blocks that are empty.